**Writing an on-call runbook for our self-hosted Claude Managed Agents. An agent has many sessions going. Must we interrupt them one at a time?**

No, pause the agent instead. Self-hosted Claude Managed Agents gained a pause capability on December 9, 2026. A single request does two things: it interrupts the agent's running sessions, and it refuses new work for that agent. New work stays refused until you unpause the agent, so the runbook needs an unpause step as well.

Add a caution next to the pause step. A pause is not a complete stop, because some work can continue during it. The on-call engineer shouldn't treat a successful pause request as proof that all of the agent's activity has ended.